A contractor named Hana is automating how a university's engineering department controls Claude Code for its staff. Before she writes any code, the administrator asks her which credential to issue, since he does not want to guess.

Her script will call the Claude API endpoint `POST /v1/organizations/claude_code/managed_settings/configuration`, which updates the Claude Code managed settings configuration: the mode and the order of RBAC Groups. The credential it accepts is an organization-level Admin API key with the `write:claude_code_managed_settings` scope. Hana asks for exactly that and passes it as a bearer token in the header `Authorization: Bearer $ANTHROPIC_API_KEY`.

The key alone is not enough. The Claude Code Managed Settings API is in beta for Claude Enterprise organizations only, so each request also needs `anthropic-beta: ce-claude-code-managed-settings-2026-10-06`. Without that header, or if the organization is not enabled for the beta, the call returns `404`.